A used-bicycle marketplace has a Ruby script that hands Claude all of its listing rewrites as one bulk job. The job finishes, and the script then fails on the line meant to collect the answers: `client.messages.batches.results(batch.id)`.

The method name is the problem. In the Claude Ruby SDK, a bulk job of this kind is a Message Batch, and the SDK has no `batches.results`. The method that reads a batch's output is `results_streaming`, which takes the batch ID and is iterated with `.each`:

```ruby
client.messages.batches.results_streaming(batch.id).each do |entry|
  puts "[#{entry.custom_id}] #{entry.result.type}"
end
```

Each `entry` carries the `custom_id` given to its request and a `result` with a type such as `:succeeded` or `:errored`. Entries arrive in any order, so the script looks up each bicycle listing by `custom_id`.